**Should my desktop driver expect two Claude calls from the same toolset to overlap, say a `type` arriving while a `left_click` is still running?**

Not from the SDK. Calls on one toolset run one at a time, which holds for both the computer toolset and the browser toolset (beta, in the Claude Python and TypeScript SDKs). A toolset's next call waits for the one in progress.

This isn't a default that you can override, as there's no way to turn it off. Setting `run_tools_eagerly=True` (TypeScript: `runToolsEagerly: true`) with streaming on the tool runner lets a call start before the response ends, but calls on a single toolset remain sequential.